Years from now, a new lawyer at an insurer may open an old case file hoping to see how it ended. The outgoing counsel wants the last note to answer that.

The matter-close skill in the litigation-legal plugin of Anthropic's claude-for-legal repository appends this final entry to the matter's `history.md`:

```markdown
## [YYYY-MM-DD] — Matter closed: [resolution-type]

**Resolution:** [narrative — what happened, on what terms]
**Final cost:** [amount + structural terms if any]
**vs. initial exposure:** [compare to matter.md intake range]
**Reserve accuracy:** [if applicable]

**Lessons:**
[2-3 sentences — honest retrospective]

**Related doc:** [settlement agreement / final order / etc., if provided]
```

The exposure line compares the cost with the range recorded at intake in `matter.md`. Reserve accuracy appears only where it applies, and the related document only if one was provided.